# Code Review: An Editing Workflow in an Agent Skill

**Submitted text from `SKILL.md`, the skill's core instruction file:**

```markdown
## Editing workflow

1. Make your edits
2. Run validation: `python scripts/validate.py output/`
```

**Comment 1: the loop is incomplete.** The draft runs a validator but says nothing about what follows a failure. A validation loop in an Agent Skill has the agent validate its own work before moving on: it does the work, runs a validator, fixes any issues and repeats until validation passes. Please add the failure branch and the exit condition:

```markdown
## Editing workflow

1. Make your edits
2. Run validation: `python scripts/validate.py output/`
3. If validation fails:
   - Review the error message
   - Fix the issues
   - Run validation again
4. Only proceed when validation passes
```

Step 3 sends the agent back to the validator after each fix, and step 4 holds it in place until the check succeeds.

**Comment 2: look at what the script prints.** The revised workflow asks the agent to review the error message, so that message should carry enough information for the agent to self-correct. A form-filling validator offers a good model: "Field 'signature_date' not found — available fields: customer_name, order_total, signature_date_signed". It states what was wrong and lists the valid options. Check that `scripts/validate.py` is similarly informative.

**Comment 3: a script is one option among several.** The validator may be a script, a reference checklist or a self-check. A reference document can fill the role as well. If the team's style guide defines what correct edits look like, add an instruction telling the agent to check its work against that reference before finalizing.